**Skill versions and the scan that follows them**

A skill version is created whenever a developer changes, adds or removes a file in a skill served over MCP. For connectors whose skills Anthropic scans (directory connectors, and custom connectors in Enterprise organizations with security scanning turned on), the scan starts when Claude tries to load the new version. It fetches the listed files from the MCP server and can take several minutes. Claude can't load the version until the scan finishes, and the scan can block it.